Taking over from a colleague who moved teams, Owen finds an unfamiliar identity provider among those his Anthropic organization trusts. He would like to learn who added it, who last changed it, and when.

The record itself answers this. In the Claude API (beta), each provider registered for workload identity federation is a `BetaFederationIssuer` object, first returned by `POST /v1/organizations/federation_issuers`. It pairs three date-time fields with three actor fields:

- `created_at` goes with `created_by_actor_id`.
- `updated_at` marks the last update and goes with `updated_by_actor_id`.
- `archived_at` goes with `archived_by_actor_id`.

Each actor field holds the tagged ID, beginning with `user_` or `svac_`, of the actor that performed the action. All three actor fields may be null, and so may `archived_at`, so any script Owen writes to print this history has to handle empty values.